**Ring 1 of Claude's tool-using agent tutorial: the minimal program**

Ring 1 is the smallest tool-using program on the Claude API: one tool, one user message, one tool call and one result. In the Python SDK it calls `client.messages.create` twice. The first response carries Claude's tool call, and the second request delivers the tool's result and returns the final answer.

```python
response = client.messages.create(
    model="claude-opus-5-6", max_tokens=1024, tools=tools,
    messages=[user_message],
)
# run the tool, then wrap its output in a tool_result user message
followup = client.messages.create(
    model="claude-opus-5-6", max_tokens=1024, tools=tools,
    messages=[user_message,
              {"role": "assistant", "content": response.content},
              tool_result_message],
)
```

Here `tools` holds the tool definition and `user_message` is the user's request.